**The company buys model access through its cloud account**

Rafael's platform team runs the Claude Code CLI against Amazon Bedrock. Designers now ask for the graphical Claude Desktop app, and Rafael assumes that installing it will use the same Bedrock setup.

By default it won't: Claude Desktop connects to Anthropic's API. The CLI is the interface that lists the third-party providers Amazon Bedrock, Google Cloud's Agent Platform, and Microsoft Foundry as supported.

Desktop has two routes away from the default. The app can be connected to a gateway so that its traffic is routed through it. Claude Desktop on 3P is the way to run the Code tab on Amazon Bedrock, Google Cloud's Agent Platform, Microsoft Foundry, or a self-hosted LLM gateway. For designers who need the Code tab on Bedrock, Rafael should set up Claude Desktop on 3P.